Oksana's MCP client watches for error `-32001` to detect that a server refused a request because headers and body disagreed. Against a recently updated server, her handler never fires, and the logs show `-32020` instead.

The number changed. SEP-2243 (created 2026-02-04), the proposal for HTTP headers on the Model Context Protocol's Streamable HTTP transport, originally assigned `-32001` to `HeaderMismatch`, the code that accompanies HTTP 400 when mirrored headers such as `Mcp-Method` or `Mcp-Name` are missing or don't match the body. After the SEP became Final, the error-code allocation update in PR #2907 reassigned `HeaderMismatch` to `-32020`. The SEP's conformance tables still print the old value, so anyone implementing against the current MCP specification should read every `-32001` there as `-32020`. Oksana updates her handler to match `-32020`.